AI Studio is the part of Asana where users build AI automations. Asana's Claude Marketplace listing names four things that can be built there: intake, routing, approvals, and status updates. No code is required to build them, according to the listing, which presents Asana as an agentic work management platform powered by Claude.